**Q: Am I right that even the read-only Glean calls in the enterprise-search skill, like search, go out as POST rather than GET?**

Yes. The API reference for the enterprise-search skill in anthropics/claude-tag-plugins says that every Glean Client REST API request is a `POST` with a JSON body, sent to a path of the form `${GLEAN_BASE_URL}/rest/api/v1/...`. That holds for searching and fetching documents as much as for submitting feedback. Two headers accompany each request: `Authorization: Bearer ${GLEAN_API_TOKEN}` and `Content-Type: application/json`. A search call looks like this, with curl's `-d` flag supplying the JSON body:

```bash
curl -sS "${GLEAN_BASE_URL}/rest/api/v1/search" \
  -H "Authorization: Bearer ${GLEAN_API_TOKEN}" \
  -H "Content-Type: application/json" \
  -d '{"query": "vacation policy", "pageSize": 5, "requestOptions": {"facetBucketSize": 10}}'
```